At a veterinary clinic, the practice manager wants the front desk staff set up as a team that can answer one another's ringing phones. The clinic's IT consultant plans to create that team in Zoom Phone through code and to adjust or remove it later.

The Zoom Phone API calls such a team a group call pickup object, abbreviated GCP in its operation IDs. Five operations manage the object itself:

```
GET    /phone/group_call_pickup             listGCP
POST   /phone/group_call_pickup             addGCP
GET    /phone/group_call_pickup/{groupId}   GetGCP
PATCH  /phone/group_call_pickup/{groupId}   updateGCP
DELETE /phone/group_call_pickup/{groupId}   deleteGCP
```

The consultant creates the object with `addGCP`, reads it by ID with `GetGCP`, changes its information with `updateGCP` and removes it with `deleteGCP`. Of these five IDs, only `GetGCP` begins with a capital letter. The list comes from the Phone reference of the partner-built Zoom plugin in the anthropics/knowledge-work-plugins repository.